**I'm new to the pitch-deck skill in anthropics/financial-services. I see it comes with some supporting documents. When is Claude supposed to open them, and what's in each?**

Claude is told to read all four at the start of the task, before doing any work, and not to wait until a problem appears. The skill says they hold patterns and anti-patterns that shape the approach. They sit in the skill's `reference/` folder:

- `formatting-standards.md` covers text, bullets, tables, charts and alignment.
- `slide-templates.md` gives guidance on mapping content to common slide types.
- `xml-reference.md` holds PowerPoint XML patterns for tables, shapes and arrows.
- `calculation-standards.md` lists financial formulas used for verification, such as CAGR (compound annual growth rate) and consensus.